**Linking GitHub for cloud work from the terminal**

Aisha maintains an open-source parsing library and wants to try Claude Code cloud sessions on it, which means connecting her GitHub account. She already uses GitHub's `gh` command-line tool on her laptop every day and is signed in there.

Those existing credentials are what the `/web-setup` command uses. It connects a GitHub account for cloud sessions using the local `gh` CLI credentials, so Aisha runs it in Claude Code on the machine where `gh` holds her login:

```
/web-setup
```

Claude Code recognizes a command only at the start of a message, so she types it first on the line. If she forgets the exact name, typing `/` followed by a few letters filters the command menu.